Tracking progress between lab tests is possible in Claude by asking, "How have my lab results changed since my last Function test?" A member can likewise get an answer to a health question like "How's my heart health?" or bring up a nutrition plan by typing "Show me my nutrition plan." Each of these prompts needs the Function Health connector turned on, an option for Function members in the United States on Claude Pro, Max, or Ultra.